Material to be analyzed and a sample to be imitated play different roles, and Anthropic's market-intelligence prompt for Claude keeps them in different places. The prompt ends on its task, "Now, analyze AcmeGiant and AcmeDataCo using this format." Just above that is the sample output, announced by "Output following this example format:". Above the sample is the competitor information, which has its own tagged block:

```text
<data>
{{DATA}}
</data>
```

The `<data>` tag marks the input, and `{{DATA}}` is the placeholder holding the spot for the competitor data.